A developer at a camper-van rental startup has written two serializers: one for tool calls that worked, and a half-finished one for calls that failed, because he assumes failures need their own block type.

They don't. On the Claude API, a failed tool call is answered with the same `tool_result` block as a successful one, and the `is_error` flag is the only structural difference. In Python, where `block` is Claude's `tool_use` request:

```python
succeeded = {
    "type": "tool_result",
    "tool_use_id": block.id,
    "content": json.dumps(result),
}

failed = {
    "type": "tool_result",
    "tool_use_id": block.id,
    "content": str(exc),
    "is_error": True,
}
```

Both keep `"type": "tool_result"`. Both carry a `tool_use_id` matching the `id` of the call being answered. Both have `content`, which holds the error text in the failure case. One serializer that adds a single extra key on failure covers everything.